Picture a support bot built on Claude's Messages API that has finished looking up an order and must now reply without making another tool call. From February 27, 2025, its request could carry the earlier `tool_use` and `tool_result` blocks without supplying `tools`, because that requirement was dropped on that date. The same update introduced an explicit setting that keeps Claude from calling any tool at all: the `none` option of the `tool_choice` parameter.